Parsing a response from the beta project tag endpoints involves knowing where the project's identifier sits and what it looks like. claude.ai has two kinds of project, classic projects and projects in the new projects experience. For the second kind, the value that comes back is the project's `chan_` ID, and the response field to read it from is named `claude_project_id`.